**The signing keys changed for the issuer behind our `flagged_messages:read` rule. Who's allowed to update them?**

Only an organization admin. The `flagged_messages:read` scope in Workload Identity Federation grants the Safety Cases API endpoint that reads a flagged message from any workspace in the organization, and rules carrying it have stricter requirements:

- An organization admin must create the federation rule in the Claude Console.
- The rule's service account needs the `admin` organization role.
- Editing the rule, or changing its issuer's signing keys, is restricted to an organization admin.

An `org:admin` access token won't do the job either. Such a token cannot update an issuer that backs a rule with a scope other than `workspace:developer` or `workspace:inference`.